Coaches on a running app review weekly plans drafted by Claude. The prompt asks for "a clear, well-organized plan," and the coaches complain that the rest day, the total distance or the closing tip goes missing or moves around.

The prompt never said which elements were required. To have Claude follow every formatting element, define the output format precisely, using JSON, XML or a custom template. A custom template fits a plan that people will read:

```text
Write this runner's weekly plan. Structure it like this:

WEEK GOAL: One sentence.
TOTAL DISTANCE: 0.0 km
MON: Session
...
SUN: Session
REST DAY: Day of week
TIP: One sentence.
```

XML or JSON can serve the same purpose when the format is described just as precisely. For JSON that must follow a schema, use structured outputs instead, unless the app needs more flexibility than a schema allows.